**Do I have to convert each MCP tool into Anthropic's own tool format before Claude can use it in .NET? That sounds like a lot of mapping code.**

No conversion step is needed. Tools from the MCP C# SDK (the `ModelContextProtocol` library) can be used directly with an `AnthropicClient` from the Anthropic C# SDK once it's exposed through the `IChatClient` interface. Connect an `McpClient`, spread the result of `ListToolsAsync` into `ChatOptions.Tools`, and pass those options to `GetResponseAsync`:

```csharp
using Anthropic;
using Microsoft.Extensions.AI;
using ModelContextProtocol.Client;

AnthropicClient client = new();

IChatClient chatClient = client.AsIChatClient("claude-opus-5-6")
    .AsBuilder()
    .UseFunctionInvocation()
    .Build();

McpClient learningServer = await McpClient.CreateAsync(
    new HttpClientTransport(new() { Endpoint = new("https://learn.microsoft.com/api/mcp") }));

ChatOptions options = new() { Tools = [.. await learningServer.ListToolsAsync()] };

Console.WriteLine(await chatClient.GetResponseAsync("Tell me about IChatClient", options));
```

The `Endpoint` value is the address of the MCP server whose tools you want to list.